**A teammate archived our production agent in Claude Managed Agents by accident. What's the call to restore it?**

No such call exists. Archiving an agent in Claude Managed Agents (beta) is permanent, and neither the SDKs nor the REST API offer an unarchive operation. Once `client.beta.agents.archive` (REST: `POST /v1/agents/{agent_id}/archive`) has run, the agent is read-only and new sessions cannot reference it. Sessions that already existed keep going. A session is a run of an agent and requires a pre-created agent, so to start new sessions you need another agent, made with `client.beta.agents.create`, and your session-creation code has to point at its ID.